**Q: I'm writing my first agent for a Claude Code plugin. Since the text describes who the agent is, I started it with "I am a code reviewer. I will check every diff." That's the right voice, isn't it?**

No, switch it to second person. In a Claude Code plugin, an agent is a Markdown file whose body becomes the agent's system prompt. The agent-development skill in the plugin-dev toolkit (GitHub repository anthropics/claude-plugins-official) advises addressing the agent directly with "You are..." and "You will...". It lists first-person phrasing, meaning "I am..." and "I will...", among the things not to do. Your opening would become "You are a code reviewer. You will check every diff." The skill's standard template starts the same way:

```markdown
You are [role] specializing in [domain].
```